**Which files may accompany a Claude for Manufacturing artifact**

An XLSX dataset can arrive next to a report page from the Claude for Manufacturing plugin, and so can the pulse's short Operations page, because each is a different deliverable that the skill had already promised. A downloadable `.html` copy of the published page cannot, since it would repeat the same content. The house style in `shared/artifact-style.md` names this restriction in its "What not to do" list as "Do not deliver the page twice."